A construction company's spend report syncs Claude Enterprise cloud sessions by asking which ones were recently active. A manager corrected a session's cost code last week, yet the report still shows the old one.

Polling the Compliance API's remote session list (`GET /v1/compliance/apps/sessions/remote`) by `updated_at` can miss a change to tags, the labels users set on a session. To follow tag changes, read the `ccr_session_tags_updated` activity in the Activity Feed. It has three limits:

* It lists the IDs of the tag keys that changed, never a key's text or a value.
* Moving a session into or out of a project doesn't record it.
* When a chat continues in a session, a tag change on that session records `claude_chat_tags_updated` instead.

Since the activity carries no values, the sync then reads `session.tags` from `GET /v1/compliance/apps/sessions/remote/{session_id}/messages` to get the current cost code.